Sweeping the airline domain of tau2-bench in the "Picking the Right Model" workshop requires the right 20 stratified values for `--task-ids` and a patch to `llm_agent.py` that feeds in `thinking` and `output_config.effort` via env vars. Claude does not have to work out the task list or the exact patch location itself, because both are written down in `references/tau2-bench.md`, a companion file of the Claude Code skill `eval-audit-and-sweep`.